**Q: I lost access to the email address I used to sign up for Claude, so I can't log in, and I'm still paying. How do I cancel and ask for a refund?**

Contact Claude's Support team from a different email address that you can use. On that message, cc the email address tied to the Claude account you are locked out of. Then write back to cancel your paid plan and request a refund, so the team can assist you. This route is meant for anyone who is unable to log in to the account associated with a payment, and losing the sign-up mailbox is one example of that situation.